Pinned models and owned prompts get hands-off treatment when a Claude API application is optimized for latency. If a model appears to be fixed by contract, or a prompt appears to belong to someone, the working assumption is that it stays exactly as it is. The item is named alongside the first proposed change, and the user is asked about it only if the code makes the assumption doubtful.